`thinking.block_binding.prefix_mismatch_behavior`, when set to `"drop_block"`, has the Claude API drop the thinking blocks that screenshot pruning (removing older computer use screenshots) invalidated on a model with preserved thinking. The request must also send the `thinking-binding-controls-2026-08-01` beta header and set `thinking.type` to `"adaptive"`. All three are needed on the first pruned request and on every later one. The relevant part of the JSON request body is:

```json
{
  "thinking": {
    "type": "adaptive",
    "block_binding": {
      "prefix_mismatch_behavior": "drop_block"
    }
  }
}
```